# Claude Managed Agents and its cookbooks: an introduction

Claude Managed Agents is Anthropic's hosted runtime for agents that keep state and use tools. Its model has three parts. The developer defines an *agent* and a sandboxed *environment* a single time. Work then runs in *sessions*, and a session carries files, tool state and the conversation forward from one turn to the next.

The teaching material for this runtime sits in the `managed_agents` folder of the `anthropics/claude-cookbooks` repository on GitHub. The notebooks there, known as the Claude Managed Agents cookbooks, show the product end to end. They include applied cookbooks, each of which builds a particular agent or system, and guided tutorials.

The guided tutorials teach the Managed Agents API surface by working through realistic workflows from start to finish. They can be read in any order, since no strict sequence is set. A good place to begin is `CMA_iterate_fix_failing_tests.ipynb`, because it introduces every API shape that the other tutorials build on. It brings in the agent, environment and session, file mounts and the streaming event loop while getting a buggy package's failing test suite to pass.

One notebook in the folder deals with data storage. `CMA_with_mongodb_atlas.ipynb` is the consolidated cookbook for developers who want to give an agent a real database, to be used for retrieval, for graph traversal and as the agent's system of record. It describes three ways to connect MongoDB to a Managed Agents agent and states, for each path, where the credential lives.